**Handoff checklist: inheriting a Rust service built on Managed Agents**

Use this list when taking over a codebase that calls Managed Agents, a beta feature of Claude Platform, through the `anthropic` Rust crate.

1. **Check which client the service constructs.** If it runs through a cloud platform client, that client has to be `platforms::aws` or `platforms::google_cloud`. The SDK's other cloud platform clients lack the Managed Agents methods.

2. **Find where the environment comes from.** When it is created in Rust, the code looks like this, with types imported from `anthropic::types::beta::environments`:

```rust
let network = BetaLimitedNetworkParams::new();
let params = EnvironmentCreateParams::new("my-dev-env")
    .config(BetaCloudConfigParams::new().networking(network));
let environment_id = client.beta().environments().create(params).await?.id;
```

   The string is the environment's name, and the last line yields the ID.

3. **Compare the host list with the agent's job.** `BetaLimitedNetworkParams` represents limited networking and reaches the environment through `.networking(...)` on the cloud configuration. Every host the agent needs should appear in `.allowed_hosts([...])` on that value.

4. **Look at the web tools.** In the agent toolset, these two calls switch off web fetch and web search, using types from `anthropic::types::beta::agents`:

```rust
let toolset = BetaManagedAgentsAgentToolset20260401Params::new()
    .add_config(BetaManagedAgentsWebFetchToolConfigParams::new().enabled(false))
    .add_config(BetaManagedAgentsWebSearchToolConfigParams::new().enabled(false));
```

   If either tool is on, confirm that the agent's task actually requires the web; otherwise turn it off.